Telling a coordinator that an agent has finished takes two values from a Claude Code plugin's settings file: the agent's name and the coordinator's session. A hook can find the `agent_name` and `coordinator_session` lines in the extracted YAML frontmatter with `grep`, strip the key with `sed`, store them in `AGENT_NAME` and `COORDINATOR`, and run the command below.

```bash
tmux send-keys -t "$COORDINATOR" "Agent $AGENT_NAME completed task" Enter
```

This technique for coordinating agents from hooks comes from the "Agent State Management" pattern of the plugin-settings skill, which ships in the plugin-dev plugin of anthropics/claude-plugins-official.